**My manager asked whether our Claude ticket router might serve some kinds of customers worse than others. I'm new to this, so how would I even find out?**

Audit the routing decisions, and do it regularly. This success criterion is known as bias mitigation, and it measures how fairly Claude routes support tickets across different customer demographics. In each audit, review the decisions for potential biases and compare routing accuracy, the percentage of tickets correctly assigned on the first try, among your customer groups. The aim is accuracy that stays consistent, within 2–3 percent, across all of those groups. A wider gap between groups means the system is missing this benchmark.